Remote.com is a plugin listed in the Claude marketplace on claude.com. Its listing says it gives access to Remote's HR, payroll, contractor, time-off and expense tools directly from Claude Code. The connection runs through the Remote MCP server, so the plugin is the means by which those five areas of Remote's tooling become reachable from a Claude Code session.